Turning a Claude model off for an entire Enterprise organization can be blocked at the last step: when a custom role has that model as its default, the save cannot go through until the role is given a different default, and the interface prompts for it. The sequence is to clear the roles from the model's role dropdown first, flip the toggle off second, and click "Save." Turning a model on means toggle first, role selection second, then "Save." Both procedures take place under Model access in Organization settings > Models.